A sports site publishes live match commentary, and its developer wants each update on screen sooner. She adds a speed option to requests that use Claude Sonnet 5.6, and they begin failing with a 400:

```
speed: "fast"
```

That setting asks for fast mode. On Claude Opus 5.6 and Claude Sonnet 5.6 it returns a 400 unless Anthropic's Fast Mode page lists it for the platform that the request is sent to. Support therefore depends on the platform, and the developer should look up hers on that page before adding the field. If it is not listed, she removes `speed: "fast"` from the request. A 400 `invalid_request_error` is not retryable, so resending the same body will not get an update through.